analyzing-financial-statements, a custom skill for Claude in Anthropic's claude-cookbooks repository, returns results with five components: calculated ratios with values, industry benchmark comparisons, trend analysis, interpretation and insights, and an Excel report with formatted results. Two of the components are conditional. Benchmark comparisons appear when they are available, and trend analysis appears if multiple periods of data are provided.